A parking app asks Claude Sonnet 5.5 to calculate a fee from tiered hourly rates and a weekend rule. The request has no tools and uses `thinking: {"type": "between_tools"}` for speed. Some fees come out wrong, so the developer appends this to the system prompt, and nothing improves:

```text
Think the problem through before you answer.
```

The thinking type is the obstacle. `between_tools` is the Claude API setting that skips up-front thinking, and when a request includes no tools, Claude Sonnet 5.5 goes straight to its answer under it. Accuracy is lower on tasks that take a few steps of working out, and the prompt line does nothing there.

She should move these requests to adaptive thinking. In that mode, the same line at the end of the system prompt makes Claude Sonnet 5.5 think before answering more often.